When a jazz musician quotes another song, only listeners who know it catch the quote, yet everyone appreciates the music. That image explains how a conceptual reference should sit inside an artwork made by Claude: it adds depth and stays unannounced, felt intuitively by people who know the subject and seen by everyone else as a masterful abstract composition. The analogy comes from the canvas-design skill in Anthropic's anthropics/skills repository.